Short on time, the maintainer of a print shop's proofing agent proposes updating only the servers tonight and dealing with container images next week. Customer artwork gets copied into the agent's sandboxes, which run from an image the shop customized.

Postponing both builds risks broken sessions on self-hosted Claude Managed Agents on Kubernetes. Copying files in and out of sandboxes is the Files API setup, and there sandbox pods can't start without the `cma-filesync` image, which is built and pushed from the new release's archive at every upgrade. The custom sandbox image carries its own risk: when it is outdated, sessions can lack features or fail to start. Avoiding that means comparing the shop's Dockerfile with `kubernetes/sandbox/Dockerfile` in the new archive, then rebuilding and pushing. Both builds belong in tonight's work.